`outcome`, `rubric` and `description` are not fields of `sessions.create()` in Claude Managed Agents (beta). An outcome, a task graded against a rubric, is always delivered as a `user.define_outcome` event. In the Python SDK the session is created normally and the event follows, with `RUBRIC` standing for the rubric value:

```python
session = client.beta.sessions.create(
    agent=AGENT_ID,
    environment_id=ENVIRONMENT_ID,
)

client.beta.sessions.events.send(
    session_id=session.id,
    events=[
        {
            "type": "user.define_outcome",
            "description": "Build a DCF model for Costco in .xlsx",
            "rubric": RUBRIC,
        }
    ],
)
```

The same event can also be placed in the session's `initial_events` array.